**Why an unsigned write-up is missing from the open total**

A shift supervisor wrote up a defect this morning, but the number of open issues on the dashboard has not gone up. The write-up has not been approved yet, and she wonders whether it was lost.

The Quality Register page in the claude-for-manufacturing plugin counts such rows separately. When an NCR (nonconformance report) is not yet `approved`, its row has the `status` value `awaiting_approval`. The quality register record contract says that a row with this status is counted in *awaiting approval* and not in *open*, and that the row shows the draft state.

To find her entry, the supervisor should check the *awaiting approval* count rather than the *open* count. Her row appears there as a draft.